**Planning skills and execution skills in the Pigment plugin: a comparison**

Several skills in the Pigment plugin for Claude open their descriptions with a label, either "Planning skill" or "Execution skill". Four of them are compared here.

| Skill | Label | When it is used |
|---|---|---|
| `architecting-multi-application-solutions` | Planning | Deciding how to split work across Pigment applications, designing Hub-and-spoke data flows, or planning Test & Deploy across environments |
| `building-a-full-application` | Planning | Building a complete Pigment application from scratch, or handling a request that spans multiple modeling phases |
| `aggregating-view-data` | Execution | Cases such as a Pigment View needing totals or subtotals, or a value that must roll up with something other than Sum |
| `auditing-a-pigment-application` | Execution | Auditing, reviewing or health-checking a Pigment application |

The two planning skills differ in scope. One deals with several applications and environments, and the other deals with a whole application or with work that crosses modeling phases.

The two execution skills address different tasks. For `aggregating-view-data`, the alternatives to Sum named in its description are average, min, max, count and last. For `auditing-a-pigment-application`, the coverage is a structured audit checklist, severity classification and the output format.

A request to design Hub-and-spoke data flows therefore matches a planning skill, while a request to add subtotals to a View matches an execution skill.